During a code review, Dmitri, a senior developer at an audio-equipment maker, looks at a junior colleague's .NET wrapper around a native library. He has two questions: how are native resources released when a C# object is finished, and how do buffers of data move between the two sides?

The video-sdk/windows skill in the partner-built Zoom plugin, which covers the Zoom Video SDK for Windows, lists C++/CLI wrapper patterns for bringing any native library to .NET. For cleanup, it pairs a destructor, `~Class()`, with a finalizer, `!Class()`, which together provide IDisposable cleanup. For arrays and buffers, it uses `pin_ptr` with `Marshal::Copy` to handle the conversion. Dmitri asks his colleague to add both the destructor and the finalizer and to use the buffer pattern. The skill's guide in `examples/dotnet-winforms/README.md` lists the cleanup approach as Pattern 4.